**Q: Just checking my reading: in the Zoom plugin's Form Completion Assistant sample, the support agent can mark up the form but the customer can't?**

That's correct. The quick start in the Form Completion Assistant guide, from the partner-built Zoom plugin in Anthropic's knowledge-work-plugins repository, passes two annotation settings to the Zoom Cobrowse SDK. It sets `allowAgentAnnotation` to `true`, so the support agent can highlight fields on the form, and `allowCustomerAnnotation` to `false`. Both live in the `settings` object handed to `ZoomCobrowseSDK.init`, next to the masking configuration:

```javascript
const settings = {
  allowAgentAnnotation: true,     // Agent can highlight fields
  allowCustomerAnnotation: false,
  piiMask: {
    maskType: "custom_input",
    maskCssSelectors: ".pii-mask"  // Hide sensitive fields
  }
};
```